**Q: Can I give Claude Cowork context for one project folder without it affecting everything else? And do I have to maintain that context by hand?**

Use folder instructions. They add project-specific context to Cowork when you select a local folder on desktop, which makes them the narrower counterpart to global instructions, the standing directions that apply to every Cowork session.

Upkeep doesn't fall entirely on you, because Claude can also update folder instructions on its own during a session. Since the feature involves a local folder, remember that local file access depends on the Claude Desktop app for macOS or Windows being open and connected, even though the session itself runs in the cloud. Cowork is available on paid plans: Pro, Max, Ultra, Team, and Enterprise.